**Pushed authorization request with Claude sign-in: required? Downside?**

*Saw the term, don't know if I need it.*

It's an option for one situation. Normally, Step 1 of Sign in with Claude redirects the browser to `https://auth.claude.com/oauth/authorize` with values such as `client_id`, `redirect_uri`, `scope`, `state`, `nonce`, and `code_challenge` in the query string, so they pass through the browser. If you want those values kept out of the browser, send a pushed authorization request as part of that step.

The cost is an added request from your back end. If having the values in the URL is acceptable to you, the plain redirect is the standard way to start the sign-in. Sign in with Claude is in beta, and its endpoints, parameters, and behavior can change.